An intern shares a Claude API workspace with senior engineers. He uploaded a few practice items while learning, and he fears that a loop deleting everything would wipe out his colleagues' work too.

The items are custom skills, expertise packages that extend Claude. The cleanup helper in the Claude Cookbook's Python notebook "Building Custom Skills for Claude" avoids this risk by filtering on `display_name`. It fetches every custom skill with the notebook's own `list_custom_skills` helper and sorts the results:

```python
all_skills = list_custom_skills(client)
notebook_skill_names = [
    "Financial Ratio Analyzer",
    "Corporate Brand Guidelines",
    "Financial Modeling Suite",
]
notebook_skills = []
other_skills = []
for skill in all_skills:
    if skill["display_name"] in notebook_skill_names:
        notebook_skills.append(skill)
    else:
        other_skills.append(skill)
```

Only `notebook_skills` can be deleted, while `other_skills` are merely printed in the report. Because the match is by name, he should run the default dry run first and check the list, since deletion is permanent.